An inspector files a defect write-up saying a surface "looks rough" but names no drawing callout or specification. His manager asks Claude for the customer report that same afternoon.

Under the root-cause-capa skill in Anthropic's Claude for Manufacturing plugin, the report is blocked. An NCR (nonconformance report) with no cited requirement blocks three outputs: the 8D corrective action report, the customer pack and the redaction diff. The skill points back to the `ncr-writeup` skill, which produces the NCR. Its reason is that nonconformance is always against a requirement.

The investigation itself does not stop. It proceeds as a draft with ranked candidate causes and an evidence appendix, labelled draft and blocked from the 8D. The manager can read the candidates that afternoon, but he gets no 8D or customer pack while the NCR cites no requirement.